**Q: I got ``Invalid `encrypted_index` in `text` block`` in Claude Code. Must be the built-in WebSearch tool saving encrypted results, right?**

Probably not. Claude Code's own WebSearch tool stores search results as plain text. The encrypted fields come from the Claude API's hosted web search tool, which is a different thing. Blocks of that kind usually enter a Claude Code conversation through a proxy or LLM gateway that ran hosted web search itself.

So look at what sits between Claude Code and the API. If you run behind a proxy or gateway, report the decryption error to whoever operates it. That advice also applies to the related wordings, such as ``Invalid `encrypted_content` in `search_result` block`` and `Failed to decrypt web search result content`.